Partial deletes are a possible outcome of Delete project, the Compliance API endpoint (Claude Enterprise only), when its target is a project in claude.ai's new projects experience. The call can delete some of the project's sessions and then respond with 429, or with a 503 that has no error code. The failure does not undo that work, and the sessions already removed stay deleted. Export any sessions you must keep before the first call.